# Decision guide: changing which folders a Claude Desktop Code tab session uses

A session in the Code tab of Claude Desktop has a project folder and can have added folders. The right procedure depends on timing and on whether you are adding or removing.

**Adding, and the local or SSH session hasn't started.** Create or edit a saved environment, put the folders under **Folders**, and start the session from that saved environment.

**Adding, and the local or SSH session is already running.** Click **+** beside the prompt box and choose **Add folder**. A folder added this way gets no worktree (isolated Git copy); Claude works in the folder itself.

**Removing an added folder.** On Claude Desktop v18.57950.1 or later, open the session details panel, find the **Environment** card, right-click the folder's name, and choose **Remove folder**.

**Removal fails because the folder is nested in another added folder.** Remove the outer folder first, and the inner one after it.

**Removal isn't possible for any other reason**, as with the project folder or a cloud session's repository. Take the folder out of **Folders** in the session's saved environment if it appears there. Then begin a new session that includes neither that folder nor any folder containing it.

None of these steps makes a folder unreachable. Claude can still get to a folder you removed or never added, for example through a parent folder in the session, through the `permissions.additionalDirectories` setting, or in Auto or Bypass permissions mode.